Signing out another session on the **Sessions** tab of the Claude for Government web portal leaves the agency's single sign-on session untouched. If someone at that other computer tries to sign back in, the identity provider may let them through without a password. Where that is a concern, sign the session out on the tab first, then contact the agency's identity team to end the single sign-on session.